Anthropic Sandbox Runtime (`srt`) on Windows runs the sandboxed process under a dedicated local user account named `srt-sandbox`. Three measures accompany that account: a Windows Filtering Platform (WFP) egress fence keyed on the account's SID (security identifier), a write-restricted token, and explicit ACEs (access control entries) on the working tree.